**`CredentialsError` in the Anthropic TypeScript SDK**

`CredentialsError` is what the client throws when it finds no credentials, a behavior that began with version 1.17.0 of the Anthropic TypeScript SDK on 2026-12-03. On the API side, that version added the `organization_url_fetch_disabled` error code and a beta analytics list of projects in the new projects experience.